**Troubleshooting: a delegated admin can't find or use a setting in Claude Enterprise**

These entries concern Enterprise members whose role is set to "Custom" and who receive admin permissions (access to specific administrative areas) through custom roles.

**A whole section is missing from organization settings.**
This is expected when the member lacks the matching admin permission. Members are shown only the sections their permissions cover. Add the permission to one of their roles.

**The Connectors page or the Plugins & skills page is missing.**
Both depend on the Libraries permission, at either View or Manage.

**Plugins & skills opens, but there is no Add menu.**
The role has Libraries at View, which makes the page read-only. The same cause explains absent availability settings and publish requests that can't be approved or denied. Raise Libraries to Manage.

**The Directory page is missing.**
It requires Directory management at Manage.

**An Admin can't open Claude Meetings (beta).**
The built-in Admin role has no access to that page. For a custom role, the requirement is Owner access (Manage), a beta permission that grants all the admin permissions of an Owner.

**A member with the Privacy permission can't set up sensitivity labels.**
Privacy doesn't include them. An Owner has to connect the Microsoft Entra tenant and choose the labels to block.

**A member can't manage API keys or workspace settings.**
Admin permissions don't extend to API key management, workspace settings, or Claude Console administration. Compliance API settings and security-key administration are excluded as well. All of these are available only to Owners and Primary Owners, so send the request to one of them.